The browser and computer toolsets (beta) in Anthropic's Python and TypeScript SDKs connect Claude to a browser or desktop that you provide. The SDK does three jobs for tool calls. It runs the checks you configured. It sends each call that passes them to your driver, the component that operates the browser or desktop. Finally, it builds the `tool_result` from whatever the driver returns.